Tomás administers Claude for a design agency. His sessions need a token for an asset server, and he would rather that token live on the machine running the company's proxy than come from anywhere else.

With the self-hosted Agent Proxy, he uses a secret reference to keep the secret on the proxy's side. He can go further and set the proxy to refuse secrets from his organization's settings, meaning the credentials saved in a bundle in **Organization settings > Claude Tag**.

That second setting has a limit. It governs what the proxy accepts, not what Anthropic holds: Anthropic still stores whatever is saved in the organization's settings. If a teammate pasted the asset server token into a bundle last month, turning on the refusal setting leaves that copy stored with Anthropic.